Orders at Tomasz's bicycle accessories store on Shopify have fallen, and he cannot tell why. Perhaps buyers are giving up at one stage of the purchase, or perhaps his analytics are counting wrong.

The shopify-conversion-funnel-diagnostics skill is meant for this situation. It belongs to Shopify Sales & CRO Skills - Automations.app, a plugin in the Claude marketplace, and it diagnoses why a Shopify store is not converting. A funnel is the series of steps a shopper passes through on the way to buying, and aggregate funnel data means totals for those steps.

The skill works from two inputs: the store's URL and that aggregate funnel data. It finds the step that is losing sales, distinguishes tracking issues, and recommends a measured fix. For Tomasz, the tracking check speaks to his doubt about whether the numbers themselves are at fault.